A scheduled deletion of the KMS key for a customer-owned Amazon S3 bucket in Enterprise Frontier Safeguards (EFS, in beta) takes two steps to undo. First, cancel the deletion before the chosen waiting period of 7 to 30 days ends. Then enable the key, because AWS leaves it disabled. If the waiting period runs out, AWS KMS deletes the key, and nobody can read what it encrypted.